All calls through a Claude Enterprise MCP tunnel share a WebSocket connection, which stays open for a long time at runtime and uses 443 TCP. Its far end is one of two Anthropic hostnames, `elm.relay.anthropic.com` or `maple.relay.anthropic.com`, and your network has to allow both. The component of the tunnel stack that opens and holds these connections is the tunnel client, `tunnel-client`.